Ending a customer's Linked billing connection from your back end requires an ID that you saved earlier. That ID is `connection_id`, returned when you exchange the authorization code at `auth.claude.com`, and it belongs in the customer's record. The same response supplies an `access_token`. For obtaining further access tokens, it includes a `refresh_token`, provided your scope requested `offline_access`. Don't expect to learn the linked organization from it, because that isn't reported. All of this is part of the Claude Platform OAuth beta.